Third-party licenses and other restrictions tied to any part of a Contribution to the Anthropic SDK for Rust, related patents and trademarks among them, are to be detailed in full in the submission when the Contributor is personally aware of them. The Contributor also vouches for having originally created each Contribution, while work submitted on behalf of others is handled under section 7. Both representations are found in section 5, Original Creation, of the project's Individual Contributor License Agreement v2.2.